Before approving a new link into the plant's quality records, a systems admin wants to know exactly what she is signing off on. She has the authority to grant access, but she can only judge from the description she is given.

The custom-connector skill in Claude for Manufacturing tells Claude to say plainly what the connector will be able to reach before it is created, not afterward. The reason is the admin's position: she grants access based on what she is told. If she later finds that the scope was broader than she expected, the plant stops trusting the next connector request. Following the skill, Claude describes the connector's reach first, so her approval rests on an accurate account of the access.